Exploring a system under test, assessing service reliability, designing and running chaos experiments and explaining experiment runs can all be done through the Steadybit MCP server. One component of the Steadybit plugin in the Claude marketplace uses that server for this work and, by the listing's account, covers topics that include the order of tool calls. Its name is steadybit, and it sits alongside a second component, get-started.